The Zoom plugin is a partner-built Claude plugin in the anthropics/knowledge-work-plugins GitHub repository, meant for planning, building, and debugging Zoom integrations. Among its Video SDK material is a macOS reference titled "macOS High-Level Scenarios", kept at `partner-built/zoom-plugin/skills/video-sdk/macos/scenarios/high-level-scenarios.md`. It lists five scenarios in this order: a pro desktop collaboration client, a broadcast control workstation, a support command center, creative studio review rooms, and internal operations and runbooks.